A web operations technician receives an agent's finished frontend and must know what files to expect and whether they need a special server. For Canopy, the build plan in Anthropic's archived riv2025-long-horizon-coding-agent-demo repository fixes this. One command produces the output:

```bash
npm run build
```

It must create clean static output in `dist/`: a single `index.html` entry point and an `assets/` folder of JS and CSS bundles. All assets carry content hashes for cache busting, so a changed file gets a new name. The output must work when served from any static host. It must be compatible with single-page application (SPA) routing through that one `index.html` and handle browser back and forward navigation correctly. It must also have no CORS issues or external dependencies at runtime.